**Where `x-mcp-header` may be placed in a schema**

`x-mcp-header`, the Model Context Protocol (MCP) annotation that mirrors a tool parameter into an HTTP header (Streamable HTTP, revision 2026-07-28), MUST only be applied to statically reachable properties. Statically reachable means that the path from the `inputSchema` root consists solely of `properties` keys. The path MUST NOT pass through `items` or any other array keyword, `oneOf`, `anyOf`, `allOf`, `not`, `if`/`then`/`else`, or `$ref`. An annotation anywhere else is invalid and makes the tool definition invalid. Nested objects are allowed:

```json
{
  "type": "object",
  "properties": {
    "target": {
      "type": "object",
      "properties": {
        "region": { "type": "string", "x-mcp-header": "Region" }
      }
    }
  }
}
```